The content-strategy skill in Anthropic's Small Business plugin begins with a pre-flight check when QuickBooks is the data source. Claude calls `company-info` to see whether the `Industry` field is populated. If the field is missing or reads "Unknown", Claude asks the owner what industry the business is in, since the category is needed for the right seasonality benchmarks, and saves the answer by calling `quickbooks-profile-info-update`. PayPal and Square do not require this profile setup.